The tool design guidance in the best practices reference of Anthropic's mcp-builder skill (anthropics/skills repository) has four points for MCP tools. Descriptions must narrowly and unambiguously describe functionality. They must also precisely match what the tool actually does. Operations should stay focused and atomic. Tools should provide annotations, which help clients understand tool behavior: `readOnlyHint`, `destructiveHint`, `idempotentHint` and `openWorldHint`. The reference warns that these annotations are hints, not security guarantees.